**Q: What does "cluster" mean in the Claude Cookbooks latency result files? And type and level, while we're at it?**

In `sweep.jsonl` and `baseline.jsonl`, two data files behind the Claude Cookbooks latency optimization notebook, four fields describe the task that a line attempted. `task` is the task's id, `type` is its job, and `level` is its level.

`cluster` names the group of tasks that are redrawn together. When tasks are independent, `cluster` holds the task's own id, so it matches `task`. Each line in these files is one task attempt, and all four fields are among those read by `Sweep` in `latency_stats.py`.